Matching cost rows to organization names and billing accounts takes two parts of a Claude for Government Analytics API response to a tenant usage key (beta). A row names its organization in `group.organization_id`, which stays `null` unless the rows are grouped by organization. The lookup list gives `id`, `name`, and `deactivated` for each organization covered by the request, including those that are excluded or had no usage. Its `billing_account_id` and `billing_account_name` reflect today's billing account only, so past usage may belong to another account. That list is the `organizations` field.